**Trying a role before the recruiting event**

Students at historically Black colleges and universities (HBCUs) and other diverse institutions can experience a potential job firsthand, and get constructive feedback, when an employer gives them simulation access ahead of a campus recruiting event. Major employers such as Bloomberg do this using Skillfully, a recruiting company that builds its job simulations on Claude, as an Anthropic case study reports.